**`BetaManagedAgentsAgent`, the return type of Get Agent**

`BetaManagedAgentsAgent` is the object that the Claude API returns from Get Agent, the beta endpoint called as `GET /v1/agents/{agent_id}`. It represents a Managed Agents `agent`. In the JSON response the object identifies its kind through a `type` field set to `"agent"`, as in this excerpt from the example 200 response:

```json
{
  "id": "agent_011CZkYpogX7uDKUyvBTophP",
  "name": "My First Agent",
  "type": "agent",
  "version": 1
}
```